**The `spend_limits` and `admin_audit` tables**

`spend_limits` is the PostgreSQL table in which the Claude apps gateway stores configured spend caps and pooled budgets. Its rows remain until they are deleted via the API. `admin_audit` is the gateway's trail of Admin API mutations, meaning the changes made through that API. Unlike the limits, the trail has a retention window, set by `admin.audit_retention_days` with a default of 365.